**Review: proxy keys in a macOS profile for Claude Desktop on 3P**

The change under review adds these lines to the `com.anthropic.claudefordesktop` payload of a macOS configuration profile, aiming to force Claude Desktop on 3P (1.44121.1 or later) through the company proxy:

```xml
<key>egressProxyUrl</key>
<string>http://user:password@proxy.example.com:8080</string>
<key>egressProxyPacUrl</key>
<string>http://wpad.example.com/proxy.pac</string>
```

The payload is the right location. Three points need attention.

**Credentials in the URL.** Neither key accepts `user:password@`, and neither accepts a SOCKS URL. For `egressProxyUrl`, an address containing a user name and password, or one lacking an `http://` or `https://` prefix, causes the app to ignore the key and use the OS proxy settings. A proxy that requires a password needs a local forwarding proxy on the device, such as Cntlm or Px, that authenticates upstream.

**Two keys at once.** With both present, `egressProxyPacUrl`, the URL of a proxy auto-configuration script, wins. Since the goal is a single fixed proxy, delete the PAC entry.

**Scheme for the local proxy.** Write the forwarder's address as `http://127.0.0.1:<port>`. Don't switch it to `https://`: a loopback proxy on that scheme cannot pass TLS verification from inside the sandboxed shell, the isolated environment where the agent's commands run. Those commands would fail to connect, and the app would log a warning when the sandbox starts.

Suggested replacement, assuming the forwarder listens on port 8080:

```xml
<key>egressProxyUrl</key>
<string>http://127.0.0.1:8080</string>
```

Add a rollout step telling users to quit and reopen Claude Desktop, because it reads the proxy keys only at launch.